A repeatable behavior that a user switches on when it is wanted, a body of specialized expertise, and a customized way of communicating are all things that can be added to conversations with Claude. What they have in common is that they give Claude a specific behavior or capability. The personalization feature that delivers them is called skills.